**Does `agent.query()` give me the answer back, or do I fetch it some other way?**

In the Python Claude Agent SDK loop used by the Claude Cookbook observability agent notebook (September 12, 2025), sending and reading are separate steps. You open `ClaudeSDKClient` as an async context manager, send the prompt with `await agent.query(prompt)`, and then iterate over `agent.receive_response()` to collect messages. The final answer is read from the `result` attribute of the last message. As a notebook cell, with the options shortened:

```python
from claude_agent_sdk import ClaudeAgentOptions, ClaudeSDKClient

prompt = "Explore this repo's git history and provide a brief summary of recent activity."
messages = []
async with ClaudeSDKClient(
    options=ClaudeAgentOptions(model="claude-opus-5-5")
) as agent:
    await agent.query(prompt)
    async for msg in agent.receive_response():
        messages.append(msg)

print(messages[-1].result)
```